Learning how Skills work on the Claude API also prepares you for the cloud platforms that offer them, since the same details apply. Two things still deserve a check before you deploy. The first is how custom Skills are shared, known as sharing scope. The second is your platform's availability: Microsoft Foundry, as an example, supports Agent Skills only on deployments hosted on Anthropic and lacks the skill version download endpoint.